**Q: Orchestrator-workers: what's the sequence of steps?**

There are two phases, as laid out in the Claude Cookbook recipe published on December 19, 2024.

The first is analysis and planning. The orchestrator, the central LLM, receives the task along with any context, analyzes which approaches would be valuable, and writes structured subtask descriptions in XML.

The second is execution. Worker LLMs carry out the subtasks that the orchestrator described, each one receiving the original task, its own subtask type and description, and any additional context.

Because the subtasks come out of the first phase at runtime, they are shaped by the specific input and not fixed in advance.